**Seeing which workspaces a destination covers**

An Anthropic organization's telemetry destinations each cover some set of its workspaces, and Terraform can read that coverage. Three nested attributes describe it: `include`, `exclude` and `all`. The Anthropic Terraform provider, which is in public beta, groups them in one read-only block on every item that its `anthropic_telemetry_destinations` data source returns, at the path `items.workspaces`.

```
items.workspaces = { all, exclude, include }
```